**What the next synchronization would undo**

If a plugin's contents are copied from a Git repository, a direct upload or deletion would last only until the next sync. Claude Enterprise therefore blocks both: nothing can be uploaded to a marketplace (plugin container) fed by a repository, and Plugins API deletion is unavailable for its plugins. A developer who wants to reword a plugin's instructions, or drop the plugin entirely, makes that change in the repository the marketplace's owner connected. This rule holds whenever the marketplace's source is `github`, `gitlab` or `public_git`.